With a nursery bill due, a landscaper who has connected his Orla books to Claude thinks about asking Claude to pay it and then shift some funds between his accounts. He wonders if there is a permission he has to switch on first.

No such permission exists on this connection, because the Orla connector for Claude cannot move money. Payments, transfers, card details and fraud verdicts are not offered at the connector's address at all, so, as Orla puts it, "there is nothing for it to be refused." Orla does have those tools, but it keeps them behind a separate door with a human signature in front of them. Through the connector, Claude can read the landscaper's balances and the queue of payments waiting for a human signature, while the payment itself goes through that separate door.